The zero data retention (ZDR) access check comes before you move traffic from your eligible customers ("end customers"). Who performs it depends on the platform. On Amazon Bedrock, Claude Models on Google Cloud (Google managed), and Microsoft Foundry, your Anthropic account team confirms that access is on. On the Claude API, Claude Platform on AWS, and Claude Models on Google Cloud (Anthropic managed), you confirm the retention settings and send a test request.